**Q: Is it true that Dust saved around $10K a day just from tuning prompt caching?**

Yes, that is the figure in Anthropic's case study on Dust, the European AI agent platform. After optimizing prompt caching with Claude, Dust's overall model spend fell by 18–19%, which amounted to roughly $10K saved per day. Two other numbers accompany it: cache reads rose from about 30% to 65% of input tokens, and input spend dropped by 22%. The 22% applies to input spend alone, while the 18–19% applies to total model spend. The case study says the efficiency gives Dust more capacity to run agents deeper and longer instead of spending on repeated context.